**Review of a study group's API setup notes**

A study group working through the Claude Academy course "Building with the Claude API" drafted notes on getting an Anthropic API key from the Claude Console. The review comments follow each draft line.

*Draft: "Make a key somewhere in the Console."*
Name the location. Keys are made on the API keys page: open it, click Create key, and complete the dialog.

*Draft: "Set Scope to the whole organization so that the key covers everything."*
Change this to Default workspace. Scope is one of the fields in the Create key dialog, and a key scoped to the whole organization needs an additional header on its requests. The course never sends that header, so an organization-wide key doesn't suit it.

*Draft: "Switch Linked account to the group leader."*
The course tells each learner to keep their own account in the Linked account field. Add a note that some members may not see this field or Scope, since the dialog varies with organization and role.

*Draft: "We're on a Team plan, so API credit needs no setup."*
The line leaves out a step. Team plans, like Max and Ultra plans, include monthly API credits, but the credits have to be claimed. Claiming them means linking a Claude Console organization to the plan, and the notes should list that as an action.